**Q: Our AWS setup doesn't look much like the basic ECS Fargate or EKS example for Claude apps gateway. Are there other reference deployments I can study?**

Yes. AWS maintains deployment samples for Claude apps gateway that cover a range of customer environments. They live in the `aws-samples/anthropic-on-aws` repository on GitHub, at https://github.com/aws-samples/anthropic-on-aws/tree/main/claude-apps-gateway. Anthropic's own AWS example, with ECS Fargate or EKS, Amazon RDS for PostgreSQL, AWS Secrets Manager and IAM-role auth to Amazon Bedrock, is a working example for customer-managed infrastructure and not a supported production deployment, so the AWS samples are a useful second reference when adapting it.